Elif operates a fleet of Model Context Protocol (MCP) servers and is reviewing a colleague's complaint: reading headers is awkward in their framework, so why not give every operation its own URL?

SEP-2243, the MCP header standardization proposal for Streamable HTTP (created 2026-02-04), gives two reasons for choosing header-based over path-based routing. The first is backwards compatibility. Path-based routing would force all existing MCP servers to take a major update and potentially to support two sets of endpoints for multiple versions, whereas headers need minimal client-side changes. The second is that infrastructure benefits outweigh framework complexity. The primary goal is to let load balancers, proxies and web application firewalls (WAFs) route and process requests without parsing the body, a benefit that holds whatever the server framework.

Elif keeps the existing endpoints. The SEP is Final and preserved as a historical record, with the current specification authoritative.